# Troubleshooting: MCP connectors look missing in Claude for M365 telemetry

**Symptom.** On the `agent.query` span, the root span that Claude for Excel, PowerPoint, Word, and Outlook send to a custom OpenTelemetry collector for each turn, the MCP counts are lower than expected.

**What the counts mean.** `mcp.configured_count` covers MCP servers that were connected or had failed when the add-in finished loading the connectors of the user's Claude account, including servers from your deployment's configuration. `mcp.connected_count` and `mcp.failed_count` divide that total. On a third-party platform connection, even one managed from the Enterprise Admin Console, all three read 0.

**Check `mcp.fetch_status` first.** It tells how reading the connector list ended.

| Value | Meaning |
| - | - |
| `success` | The list was read |
| `error` | A request was refused or failed |
| `timeout` | A response took more than 5 seconds |
| `no_auth` | No Claude sign-in token was available to send |
| `not_attempted` | The load was unfinished when the turn ended, or the add-in does not load Claude account connectors, as on a third-party platform connection |

**Then read the timing.** `mcp.fetch_duration_ms` is the milliseconds spent reading the list. Pages hold up to 100 connectors, so the figure may add up several requests. Expect roughly 0 with `no_auth`, because nothing is sent, and no attribute at all with `not_attempted`.

**Treat the HTTP code with care.** `mcp.fetch_http_status` shows only the last response received. A 200 can sit beside `error` or `timeout` when it came from an earlier page or from a response the add-in could not read. The attribute is missing for `not_attempted`, for `no_auth`, and when no response arrived.